**`client.beta.vaults.credentials.create` (Ruby SDK, Claude Managed Agents)**

`client.beta.vaults.credentials.create` adds a credential to an existing vault, the Managed Agents store for MCP server credentials. Its first positional argument is the vault ID. Keywords follow: `display_name:` labels the credential and `auth:` carries the authentication details.

```ruby
credential = client.beta.vaults.credentials.create(
  vault.id,
  display_name: "Alice's Slack",
  auth: {
    type: "mcp_oauth",
    mcp_server_url: "https://mcp.slack.com/mcp",
    access_token: "xoxp-...",
    expires_at: "2026-04-15T00:00:00Z",
    refresh: {
      token_endpoint: "https://slack.com/api/oauth.v2.access",
      client_id: "1234567890.0987654321",
      scope: "channels:read chat:write",
      refresh_token: "xoxe-1-...",
      token_endpoint_auth: {type: "client_secret_post", client_secret: "abc123..."}
    }
  }
)
```